**Q: Can I count on every claimed work item having a secret? And is it delivered the same way to a shell script and to SDK code?**

No to both. In self-hosted Claude Managed Agents (beta), a claimed work item can carry a per-session `secret`, but not every item does.

A script called by `ant beta:worker poll --on-work` gets the work item as JSON on standard input and reads its `secret` field:

```bash
ANTHROPIC_WORK_SECRET="$(jq -r '.secret // empty')"
```

Code that uses the SDK poller reads `secret` (`Secret` in Go) on each claimed item. A Python launcher covers the missing case with `work.secret or ""`. A worker left with no usable secret and no environment key exits with an error and runs no tool calls. Never log the secret.